# Worked example: reading a child organization's Plugin history

An administrator at a Claude Enterprise parent organization wants the release notes of a Plugin in one of its child organizations. Anthropic's Plugins API provides them through `GET /v1/organizations/plugins/{plugin_id}/versions`, which returns a Plugin's versions starting with the most recent.

The plain call looks like this:

```bash
curl https://api.anthropic.com/v1/organizations/plugins/$PLUGIN_ID/versions \
    -H 'anthropic-version: 2026-10-21' \
    -H "Authorization: Bearer $ANTHROPIC_API_KEY"
```

Her Admin API key has the `read:org_audit` scope and was created for all of the parent's linked organizations. A key of that kind, or a `read:compliance_org_data` key created the same way, can redirect the read to a child with `organization_id`. She stores the child's `org_`-prefixed ID in `CHILD_ORG` (its UUID would work equally well):

```bash
curl "https://api.anthropic.com/v1/organizations/plugins/$PLUGIN_ID/versions?organization_id=$CHILD_ORG" \
    -H 'anthropic-version: 2026-10-21' \
    -H "Authorization: Bearer $ANTHROPIC_API_KEY"
```

Had the value matched neither format, the reply would be a 400. A 404 would come back for an organization outside the parent's children, or for one without the Plugins API, which is unavailable to Claude Platform (Claude Console) organizations and those with HIPAA readiness enabled.

An abbreviated version object from the response:

```json
{
  "id": "pluginver_01KaZmQpRsTuVwXyZ2b4c6d8",
  "type": "plugin_version",
  "display_name": "Code Review Helper",
  "manifest_version": "1.2.0",
  "release_notes": "Adds a review checklist for database migrations.",
  "content_scan": {
    "assessment": "warn",
    "reason": "credential_exposure",
    "status": "completed"
  }
}
```

The omitted fields are `created_at`, `created_by`, `description`, `plugin_id`, `reach` and `components`, whose entries give a `name`, `description` and `type` (for instance `"skill"`).